# Code review: labeling Slack disconnections from the Claude Compliance API

A teammate submitted this Python helper. It labels Claude in Slack disconnections read from the Compliance API activity feed, `GET /v1/compliance/activities`.

```python
def target_kind(activity):
    if activity["slack_team_id"].startswith("E"):
        return "Enterprise Grid organization"
    return "single workspace"
```

**Blocking: the prefix check is unreliable.** On a `slack_workspace_claim_revoked` activity, `slack_team_id` holds one of two things. It is a Slack team id when `scope` is `workspace`, and an Enterprise Grid org id when `scope` is `enterprise_grid`. The first letter cannot settle which, because legacy workspaces exist whose team ids start with E. This helper would report such a workspace as a whole Grid organization.

**The mislabel is a large one.** The `scope` field states the blast radius of the revocation. A value of `workspace` covers one Slack workspace, while `enterprise_grid` covers every workspace in a Slack Enterprise Grid organization.

**Handle a missing scope.** The field is optional and may be null, so the helper needs a third outcome that does not fall back on the prefix.

```python
def target_kind(activity):
    scope = activity.get("scope")
    if scope == "enterprise_grid":
        return "Enterprise Grid organization"
    if scope == "workspace":
        return "single workspace"
    return "unknown"
```

**Suggestion: cover connections too.** The opposite event is `slack_workspace_claimed`, recorded when a Slack workspace or Enterprise Grid organization is connected to the organization for Claude in Slack. It also carries a `slack_team_id` string and an optional `scope`, and there `scope` describes the blast radius of the claim with the same two values. The revised helper reads only `scope`, so it labels both activity types without further changes.